**The Four-Part Analysis of a Liability Cap in saas-msa-review**

Anthropic's claude-for-legal GitHub repository includes the Commercial Counsel plugin (`commercial-legal`), whose saas-msa-review skill instructs Claude on reviewing SaaS subscription agreements. On limitation of liability, the skill's position is that "The cap amount is the least important part of the cap." It replaces a single playbook check with four steps: direct versus indirect or consequential damages, the cap base, the interaction between cap and carveouts, and the team's playbook position on each dimension.

The first step asks whether the cap reaches all liability or only direct damages. A 12-month cap on direct damages that leaves consequential damages uncapped is, in the skill's words, "a completely different position" from a 12-month aggregate cap, so Claude is told to state both treatments explicitly.

The second step concerns the base, meaning the fees against which the cap is measured. The skill lists five things a "12-month cap" could mean: fees paid in the 12 months preceding the claim, fees payable in the current 12-month period, fees over the last 12 months of usage, fees under the current order form, or total fees ever paid. Because these can differ by an order of magnitude, the contract language is quoted verbatim and any ambiguity is flagged for confirmation before signing.

Carveouts, the claims that sit above the cap, are the third step. The skill's example is a $100K cap alongside uncapped indemnity for data breach, IP and confidentiality, which it calls functionally uncapped for the claims that actually arise in SaaS disputes. Claude is to list what sits above and below the cap and judge whether the capped surface is meaningful or nominal for that vendor's risk profile. The fourth step compares these findings with the team's playbook.